**Q: Legal wants to know which terms cover signing in with Claude, and engineering wants to know whether the endpoints are frozen. What do I tell them?**

For legal: signing in with Claude is a Beta Service, meaning prerelease software. It's provided under your agreement with Anthropic, such as the Commercial Terms of Service, and under the Service Specific Terms.

For engineering: the endpoints aren't frozen. Endpoints, parameters, and behavior can all change during the beta, so sign-in code that works today may need updates later. Anthropic also warns that the feature might not be suitable for production use, which both teams should weigh before relying on it for real users.